**I forgot to note the latest version before uploading**

*Oops. Create a version failed with a `500` in Claude Platform's Plugins API, and my script never captured `latest_version_id` beforehand. The plugin has dozens of versions. Which ones matter?*

Fall back on time. List the plugin's versions and look only at those created since your first attempt. Had you recorded `latest_version_id` before the upload, the candidates would be the versions newer than that one, so add that step to your script for future runs. Within the candidates, look for a version that is yours, meaning its `created_by` is an `api_actor` with your key's `api_key_id`. Listing is a read, so the key needs a read scope as well as `write:plugins`.